A consultant is wiring an assistant into a retailer's systems, where the login service address ends in a tenant name: `https://auth.example.com/tenant1`. He tacked the settings path onto the end of that address as his first and only guess.

The Model Context Protocol (MCP) specification 2026-07-28 fixes the sequence. When the issuer URL, the identifier of the authorization server, has a path component, MCP clients MUST try these metadata endpoints in priority order:

1. OAuth 2.0 Authorization Server Metadata with path insertion: `https://auth.example.com/.well-known/oauth-authorization-server/tenant1`
2. OpenID Connect Discovery 1.0 with path insertion: `https://auth.example.com/.well-known/openid-configuration/tenant1`
3. OpenID Connect Discovery 1.0 with path appending: `https://auth.example.com/tenant1/.well-known/openid-configuration`

Path insertion puts the well-known segment between the host and `/tenant1`, while path appending puts it after `/tenant1`. Appending is the last option and appears in the list for OpenID Connect alone, so the consultant needs to try both insertion forms before it.